The `data` array in a List Project Tag Keys response contains one object for each tag key, the reporting category in Claude Enterprise project tags (beta). A `next_page` field sits beside `data` at the top level. A response with a single tag key has this shape:

```json
{
  "data": [
    {
      "type": "project_tag_key",
      "id": "tkey_011CBw5RtN2mKq8sHbYx3LdZ",
      "key": "team",
      "allow_any_value": true,
      "created_at": "2026-11-12T16:40:09Z",
      "archived_at": null
    }
  ],
  "next_page": null
}
```

The object's `type` is `project_tag_key`.